Tournament organizers using a board game rules referee want to read how Claude reached each ruling. The developer streams from Claude Opus 5.6 with the Python SDK and turned thinking on, yet the "reasoning" field in every saved ruling is blank.

The request never asked for that text. The thinking display setting controls what thinking deltas carry, and its `"omitted"` value, which sends no text, is the default on Claude 4.7 and later models and on Claude Mythos Preview. Setting `display` to `"summarized"` inside the `thinking` parameter requests a summary of the reasoning:

```python
with client.messages.stream(
    model="claude-opus-5-6",
    max_tokens=20000,
    thinking={"type": "adaptive", "display": "summarized"},
    messages=[{"role": "user", "content": "Can a player trade during another player's turn?"}],
) as stream:
    for event in stream:
        if event.type == "content_block_delta" and event.delta.type == "thinking_delta":
            print(event.delta.thinking, end="", flush=True)
```

On Claude Opus 5.6 the summary comes after reasoning finishes, so a pause precedes it.